Section 6 of the Individual Contributor License Agreement v2.2 for Anthropic's Claude for Legal project is titled "Support and Warranties." The agreement is kept as CLA.md in the anthropics/claude-for-legal GitHub repository. On support, section 6 says contributors are not expected to provide it for their Contributions, except to the extent they desire to do so. A Contribution is an original work of authorship intentionally submitted to Anthropic, PBC for inclusion in, or documentation of, its products. Contributors have three options: they may provide support for free, for a fee, or not at all.